**`strict: true` and structured outputs share retention rules**

Strict tool use, enabled with `strict: true` on tools, uses the same grammar pipeline as structured outputs in the Claude Messages API, so one set of retention rules covers both. Prompts and outputs are not stored. Only the JSON schema is cached, for up to 24 hours since last use. Both are HIPAA eligible and rated "Yes (qualified)" for zero data retention (Legacy ZDR and the beta Enterprise Frontier Safeguards ZDR), meaning that a bounded artifact is retained briefly. Protected health information (PHI) must not be included in JSON schema definitions.